Some Model Context Protocol (MCP) SDKs are not obliged to ship a stable release, publish a roadmap or state a dependency policy. For these SDKs the tier rules set no deadline for triaging issues, resolving critical bugs or adding new protocol features, and they set no floor for documentation or for the conformance pass rate. SDKs held to none of these requirements are classed as Tier 3, the Experimental tier.